To get Claude to return an object with an email address and a plan name, write the JSON schema for that object and attach it to the Messages API request. The schema goes under a `schema` key, next to `"type": "json_schema"`, and both sit inside `format` within `output_config`. That location, `output_config.format`, is how structured outputs on the Claude API receive a raw schema.

```json
"output_config": {
  "format": {
    "type": "json_schema",
    "schema": {
      "type": "object",
      "properties": {
        "email": {"type": "string"},
        "plan_interest": {"type": "string"}
      },
      "required": ["email", "plan_interest"],
      "additionalProperties": false
    }
  }
}
```